Survivorship bias is defined in the `/validate-data` skill, part of the data plugin in Anthropic's knowledge-work-plugins repository, as analyzing only entities that exist today and ignoring those that were deleted, churned or failed. One example is studying the behavior of "current users", which misses users who churned. Another is looking at "companies using our product", which ignores companies that evaluated it and left. The prevention is to ask "who is NOT in this dataset?" before drawing conclusions.